**Our dashboard ranks Claude Enterprise members by spend, and this morning one of our heaviest users dropped to the bottom with zero. Did her usage get wiped?**

A zero there doesn't establish that anything was lost. Your dashboard is presumably reading `period_to_date_spend`, the field in which the Spend Limits API reports a member's spend so far in the period. That reading can be temporarily unavailable, and while it is, the API puts `"0"` in the field and does not return an error. An active member can therefore show `"0"` alongside colleagues with normal figures. Treat the field as informational. The Spend Limits API, for context, is available to Claude Enterprise organizations only, and its `GET` endpoints need an Enterprise Admin API key with the `read:spend_limits` scope.